**Legal Brain Agent MCP server: how many tools, and what are they called?**

One. The Claude marketplace listing for the Legal Brain Agent (「LegalBrain エージェント」) MCP server shows a single entry under its Tools heading:

```
ask_legalbrain
```

No separate tools are listed for statutes, case law, books or guidelines, although those are the kinds of material that the agent is described as cross-searching. The server was developed by Bengo4.com for lawyers and corporate legal professionals working in Claude, and using it requires a paid LegalBrain エージェント contract.